A team that maintains a code review bot compares the agent configuration it sent with the one that came back. Each tool entry in the response has a `type` field that the request never contained, and someone wonders whether their stored JSON needs rewriting.

It does not. In Claude Managed Agents (beta), an entry in the `configs` array of `agent_toolset_20260401` may leave out `type`, because the server infers it from `name`. Responses always include it. A request whose entries set only `name`, `enabled`, and `permission_policy` is valid either way, so both of these entries are accepted:

```json
{ "name": "web_fetch", "enabled": false }
```

```json
{ "name": "web_fetch", "type": "web_fetch", "enabled": false }
```

The Claude SDKs do type each entry by tool, using `type` as the discriminator, but that typing leaves the serialized JSON unchanged.